# Design note: a dashboard for Claude Code agent proxy activity

**Data source.** The dashboard reads the Compliance API feed `GET /v1/compliance/activities` and has three panels.

**Panel 1: configuration.** Agent proxy profiles are named, reusable bundles of access policy that administrators bind to parts of the organization. The panel lists `ccr_agent_proxy_profile_created`, `ccr_agent_proxy_profile_updated`, `ccr_agent_proxy_profile_deleted`, `ccr_agent_proxy_profile_bound` and `ccr_agent_proxy_profile_unbound`. A bind applies the policy to Claude Code sessions in a scope and an unbind lifts it from that scope. Deletions are highlighted because they remove the policy from everything the profile was bound to. The panel also shows `ccr_agent_created` and `ccr_agent_deleted` for Claude Code agents, plus `ccr_agent_proxy_destination_created` and `ccr_agent_proxy_destination_deleted`. A destination is a server that a rule can send a session's allowed outbound requests to instead of the host named in each request.

**Panel 2: token issuance.** Two series are plotted:

- `ccr_agent_proxy_anthropic_oidc_token_minted`: one event per fresh short-lived identity token minted for an anthropic_oidc credential.
- `ccr_agent_proxy_anthropic_oidc_token_exchanged`: one event per exchange of a minted token for short-lived credentials in the organization's own cloud. Only exchange targets such as "aws" and "gcp" produce it, as "direct" has no exchange step.

Neither series is labeled as traffic volume. A request served from the token cache mints nothing, a request served from the exchanged-credential cache exchanges nothing, and the corresponding event is not recorded. Per-request detail lives in the agent proxy network events.

**Panel 3: export reads.** `ccr_agent_proxy_network_events_listed` shows that a Claude Code network activity export was accessed for a given hour. Audit log exports sit beside it: `audit_log_export_started` when one is initiated, and `audit_log_export_accessed` when the file is accessed or downloaded via signed URL.